Logs from a used-car valuation app puzzle its developer. Claude asked for a web search on market prices and, in the same response, for the dealer's own service-history function, but no search results came back.

This is how the Claude API treats a mixed group of parallel tool calls. Web search is a server tool, which the API runs, while the service-history function is a client tool, which the application's code runs. When Claude calls both kinds in the same group, the API returns `stop_reason: "tool_use"` without running the server tool, so that the client tools can run first. The search is waiting, and it runs once a follow-up request delivers the client tool's `tool_result`. With programmatic tool calling, the same response shape means something else: code in the `code_execution` tool has already started and is paused for the results.